A platform lead collects usage events and metrics from her team's Claude Code sessions through OpenTelemetry. She also wants the team to use Code Mode, in which Claude runs scripts that make tool calls, and she wonders whether the two can be on together.

Claude Code 2.1.329 added support for that. Code Mode can be turned on while OpenTelemetry events and metrics are enabled, and each tool call the code makes sends its events. Tracing is the exception: with tracing on, Code Mode still stays off.

Version 2.1.329 also changed Code Mode to start when telemetry, nonessential traffic or feature flags are turned off. An administrator who does not want Code Mode running can keep it off in managed settings.